**Transport security for MCP Server Cards**

MCP Server Cards, the metadata documents that describe remote Model Context Protocol (MCP) servers ahead of a connection, SHOULD be served over HTTPS with certificate validation under SEP-2127 (created 2026-01-21, Final, kept as a historical record). Cards are advisory, and clients verify their claims against live runtime metadata. For that reason, a compromised card primarily affects discoverability rather than security. Normative transport requirements are maintained in the `experimental-ext-server-card` repository.